**Verified connectors in Claude**

A Verified connector is one whose tools Anthropic has tested for quality and compatibility, and which met the requirements of Anthropic's Software Directory Policy at the time of review. Claude shows a checkmark next to its name. The label has limits: verification is not a security audit, and it does not guarantee how the connector will perform. The developer still operates the connector and controls its tools, so those tools can change after the review is finished.